**Briefing: the Telegram plugin for Claude Code**

The Claude plugin marketplace on claude.com carries a plugin named Telegram, listed at `https://claude.com/marketplace/plugins/telegram`. Its listing calls it a "Telegram channel for Claude Code" and describes it as a "messaging bridge with built-in access control." The word bridge names the plugin's role: it links Telegram, the messaging service, with Claude Code.

Access control, meaning the rules about who may use the channel, is described as built in. It is part of the Telegram plugin itself. The listing names three things that fall under it:

- pairing
- allowlists, which are lists of what is permitted
- policy

All three are managed through a single command:

```
/telegram:access
```

The command has two parts separated by a colon. The first part, `telegram`, matches the name of the plugin, and the second part, `access`, matches the access control that the command manages. A person who runs the Telegram channel for Claude Code therefore uses the same command for pairing as for allowlists and for policy.

The marketplace listing showed 100,332 installs for the Telegram plugin at the time it was recorded.